Weddings and corporate lunches call for different instructions, so a caterer's C# developer plans to hand over fresh instructions, a model choice and a tool list whenever a menu-costing run begins.

Claude Managed Agents (beta), Anthropic's hosted surface for server-managed stateful agents, does not arrange things that way. It has two objects: the agent, a persistent config, and the session, which is created for each run. Three settings live on the agent and never on the session:

- `model`
- `system`
- `tools`

His design therefore has to place the model, the system prompt and the tools in the agent config, create that agent once, and reference it by ID for every run. To see the split applied in C#, he can run the onboarding interview of the `claude-api` skill in Claude Code, which covers Agent configs versus Sessions:

```text
/claude-api managed-agents-onboard
```